# Troubleshooting cached results in MCP clients

These entries apply to Model Context Protocol (MCP) version 2026-07-28, where servers attach `ttlMs`, a time-to-live in milliseconds, to cacheable results such as those of `tools/list` and `resources/read`.

**A tool call fails with method-not-found or invalid parameters, yet the cached tool list has not expired.**
The server may have changed its tools. `ttlMs` says how long a client can reasonably avoid re-fetching, and servers MAY alter the underlying data before it runs out. An unexpected error of this kind is a reason to believe the data changed, so the client MAY re-fetch early.

**Old content is still shown after the server sent a notification.**
The client is probably checking only the clock. A relevant notification invalidates a cached response even while it is fresh, and the entry should be considered stale at once. For a cached `resources/read` result, the trigger is `notifications/resources/updated` for that resource or for one of its sub-resources, so matching on the exact resource alone misses cases. For a cached `tools/list` result, the trigger is `notifications/tools/list_changed`.

**The entry expired and the re-fetch fails.**
When errors such as network issues or server downtime occur during re-fetching, the client MAY serve the stale response.

**The response has no `ttlMs`.**
This should only occur with older server versions. Clients SHOULD assume a default of `0`, meaning immediately stale, and depend on notifications or their own caching heuristics.

**The response has a negative `ttlMs`.**
Clients SHOULD ignore the value and handle it as `0`.